`getAccessToken`, in the WebSocket example of the Zoom plugin's guide "Retrieve Meeting Details and Subscribe to Events", obtains a Server-to-Server OAuth access token. It POSTs to `https://zoom.us/oauth/token` with a form-encoded body containing `grant_type=account_credentials` and `account_id`. The Authorization header is `Basic` plus the base64 encoding of the client ID and client secret joined by a colon. The function returns the response's `access_token` field.

```javascript
async function getAccessToken() {
  const credentials = Buffer.from(
    `${process.env.ZOOM_CLIENT_ID}:${process.env.ZOOM_CLIENT_SECRET}`
  ).toString('base64');
  
  const response = await axios.post(
    'https://zoom.us/oauth/token',
    new URLSearchParams({
      grant_type: 'account_credentials',
      account_id: process.env.ZOOM_ACCOUNT_ID
    }),
    {
      headers: {
        'Authorization': `Basic ${credentials}`,
        'Content-Type': 'application/x-www-form-urlencoded'
      }
    }
  );
  
  return response.data.access_token;
}
```